Claude Science, the set of research plugins in Claude, lets you store your own API key for a website that one of its plugins uses. Members of a Team or Enterprise organization depend on an Owner to prepare this first. The Owner opens **Organization settings > Capabilities**, allows the site there in case it is waiting to be allowed, and switches on the toggle called **API keys for plugins**.